**Q: Our Java service sets `maxTokens` on Claude batch requests, and 128,000 seems to be the wall. Is that the hard maximum?**

Not for batches. The Message Batches API, which processes Messages requests asynchronously, has a beta called extended output. Send the beta header `output-300k-2026-03-24` and the cap on a batch request rises from 128,000 to 300,000 output tokens. The setting is `max_tokens` in the API, `maxTokens` in the Java and PHP SDKs, and `MaxTokens` in C# and Go.

Two conditions apply. Extended output works only on the Message Batches API, and the model must have a batches ceiling in Claude's output limits table. On Claude Opus 5.6 and Claude Sonnet 5.6, a request above 128,000 output tokens fails even with the header.